**Worked example: museum captions, from token count to batch results in Python**

A museum has short exhibit notes and wants `claude-opus-5-6` to turn each into a wall caption, using the Anthropic Python SDK.

The developer first checks the size of a prompt. `client.messages.count_tokens()` takes `model` and `messages` and returns an object with `input_tokens`. For scale, Anthropic's example counts `10` for the user message `"Hello, world"` on `claude-opus-5-6`. This count comes before sending. The after-the-fact counterpart is the `usage` property on a `client.messages.create(...)` response, which reports exact usage like `Usage(input_tokens=25, output_tokens=13)`.

```python
from anthropic import Anthropic

client = Anthropic()
notes = {"clay-lamp": "Oil lamp, terracotta.", "bronze-key": "Door key, bronze."}


def prompt(note):
    return [{"role": "user", "content": f"Write a wall caption: {note}"}]


count = client.messages.count_tokens(
    model="claude-opus-5-6", messages=prompt(notes["clay-lamp"])
)
print(count.input_tokens)

client.messages.batches.create(
    requests=[
        {
            "custom_id": name,
            "params": {
                "model": "claude-opus-5-6",
                "max_tokens": 1024,
                "messages": prompt(note),
            },
        }
        for name, note in notes.items()
    ]
)
```

The notes go out together as a Message Batch, an array of requests submitted under `client.messages.batches`. The exhibit name serves as the `custom_id`, and `params` carries ordinary Messages API parameters.

Collection waits until the batch's `.processing_status` equals `'ended'`, the sign that it has been processed. A second script then reads the captions and prints content only for entries whose result type is `"succeeded"`:

```python
batch_id = "batch_abc123"
result_stream = client.messages.batches.results(batch_id)
for entry in result_stream:
    if entry.result.type == "succeeded":
        print(entry.result.message.content)
```